In C#, `BetaRunnableTool` combines a `Name`, a `Definition` of type `BetaTool`, and an async `Run` delegate taking `(toolUse, cancellationToken)`. The definition's `InputSchema` maps property names to `JsonElement` values and lists mandatory fields in `Required`. The Claude API's beta tool runner takes such tools as the second argument of `ToolRunner`, and `RunUntilDoneAsync()` finishes the loop. `CheckStock` is your own method.

```csharp
var client = new AnthropicClient();

var stockTool = new BetaRunnableTool
{
    Name = "check_stock",
    Definition = new BetaTool
    {
        Name = "check_stock",
        Description = "Check inventory for a product.",
        InputSchema = new InputSchema
        {
            Properties = new Dictionary<string, JsonElement>
            {
                ["sku"] = JsonSerializer.SerializeToElement(new { type = "string" }),
            },
            Required = ["sku"],
        },
    },
    Run = async (toolUse, cancellationToken) =>
        await CheckStock(toolUse.Input["sku"].GetString()!, cancellationToken),
};

var runner = client.Beta.Messages.ToolRunner(
    new MessageCreateParams
    {
        Model = Model.ClaudeOpus5_6,
        MaxTokens = 1024,
        Messages = [new BetaUserMessageParam { Content = "Is SKU B-210 in stock?" }],
    },
    [stockTool]
);

Console.WriteLine(await runner.RunUntilDoneAsync());
```